**New to evaluating prompts here. I have three candidate code-review prompts for Claude Opus 4.8. Can I just read a few outputs and pick one?**

Measure them instead. Run each candidate against a subset of your evals or test cases, and iterate on the wording to validate gains in recall or F1 score. Recall is the fraction of real bugs that get reported, and F1 combines recall with precision, the fraction of reports that are real bugs.

Numbers matter here because prompt wording can move those metrics in opposite directions on Claude Opus 4.8. A line like "be conservative" typically raises precision, while measured recall can fall, because the model might identify bugs and not report them. A handful of tidy-looking reviews won't show what was left out.